Dispatchers at a courier firm follow Claude's work in a Go terminal panel. Its developer wants reply text printed as it comes, JSON fragments shown too, and a line break once each message ends. With the Claude Go SDK's beta streaming tool runner (`NewToolRunnerStreaming`), two type switches sort the events. This code goes inside the inner loop over the `events` that `runner.AllStreaming(ctx)` yields:

```go
switch eventVariant := event.AsAny().(type) {
case anthropic.BetaRawContentBlockDeltaEvent:
	switch deltaVariant := eventVariant.Delta.AsAny().(type) {
	case anthropic.BetaTextDelta:
		fmt.Print(deltaVariant.Text)
	case anthropic.BetaInputJSONDelta:
		fmt.Print(deltaVariant.PartialJSON)
	}
case anthropic.BetaRawMessageStopEvent:
	fmt.Println()
}
```

The first switch, on `event.AsAny()`, separates content increments (deltas) from the message stop event. The second, on `Delta.AsAny()`, tells the delta kinds apart: `BetaTextDelta` carries `Text`, while `BetaInputJSONDelta` carries `PartialJSON`.